A read may be handed a schema of fields about a household that none of the specific CAISey templates covers. In that case the question for CAISey, the assistant of CAIS, is built in three parts: the opening "For {household}, please give" with the subject in place of `{household}`, the fields in plain words in their original order, and the identity request asking CAISey to name the household. The Claude for Financial Advisors plugin sets out this pattern under "Any other schema" in `ask-caisey.md`.